A wedding-planning agency keeps Claude connected to its vendor directory from a Kubernetes cluster, and a colleague runs a Docker Compose install on a single host. Both logs show `connection from a non-loopback address`. Can both be ignored?

Only one can, and only after a check. The warning comes from the proxy of an MCP tunnel in Claude Enterprise, and its meaning depends on the deployment.

- **Docker Compose:** the warning appears for each request. It is expected when `peer_addr` is the address of the `tunnel-client` container, so compare the two.
- **Helm:** something other than the pod's own tunnel client connected to the proxy. Check that `networkPolicy.ingress.enabled` is `true`, and that the cluster's network plugin enforces NetworkPolicy.

For the agency's cluster, both Helm checks are required. If the value in `values.yaml` has to be edited, apply the change afterward.